Asana AI, the Claude-powered offering from Asana, was used by a leading outdoor advertising company that was exploring AI to transform its creative request process. Anthropic's customer story on Asana does not name the company. It reported that with Asana AI the company could triage requests, deliver tailored recommendations on ad designs, and streamline its ad creation process, leaving teams more time to be creative.